Letter case does not matter when Claude Enterprise skill usage is filtered by a skill's name, which is the job of the `skill_name` dimension. Scoping to one member needs the tagged id (`user_...`) that appears in responses, passed as `user_id`. Selecting by how a skill is shared uses `organization`, `private` or `public` under `share_status`. All three are `dimension:value` entries in the `filter[]` parameter of the Claude API's beta endpoint `GET /v1/organizations/analytics/skills`, which requires the `read:analytics` scope.